**Q: Surely the Claude API would catch a typo in a tool name under `configs`? My MCP request went through without an error, so I figure the names are right.**

A successful request doesn't prove that. In the MCP connector (beta, Messages API), `configs` is the part of an `mcp_toolset` that holds per-tool overrides keyed by tool name. The API accepts a name there even when the MCP server has no such tool, because a server's tools can change. A misspelled key therefore passes validation.

Compare your keys with the server's actual tool names yourself, especially in a denylist, where tools are enabled by default. Server names are treated more strictly: the toolset's `mcp_server_name` must match a server defined in `mcp_servers`.